**Which Anthropic API handles attaching our KMS key on Claude Platform?**

*I've created the key in our cloud already and want to finish the job from code.*

Use the Admin API. On Claude Platform, it can both add an encryption key and attach it for customer-managed encryption keys (CMEK), the feature where Anthropic encrypts certain data at rest using a key from your AWS KMS, Google Cloud KMS, or Azure Key Vault.

Before running anything, ask your Anthropic account team to turn CMEK on for your eligible organization. Setting it up on Claude Platform takes the Organization Admin role. Confirm that you're attaching the right key, since an attached key can't be removed or replaced.